**Worked example: a small-business owner takes the quick start**

Suppose a US small-business owner with no regular lawyer installs Anthropic's corporate-legal plugin in Claude Code, runs `/corporate-legal:cold-start-interview` and chooses the quick path. The steps below follow what the cold-start-interview skill instructs Claude to do.

Part 0, which covers role, practice setting and integrations, asks who will use the plugin day to day. The choices are a lawyer or legal professional, a non-lawyer with an in-house or outside attorney to consult, or a non-lawyer without regular attorney access. The owner picks the third.

That answer triggers a one-time explanation. Claude is to say that it will pause before steps with legal consequences, such as signing a contract, terminating someone, sending a demand, filing something, clearing a launch or responding to a regulator. At those points it will ask whether an attorney has reviewed the matter and will put together a short brief so that the attorney conversation is fast.

Because the owner has no attorney, referral advice follows. The relevant regulator in the US is the state bar, and the skill says most regulators run a lawyer referral service. Local law school clinics and SCORE mentors are also suggested for small businesses.

Suppose the integration check then finds no Box connector. Claude is to explain that in Claude Code the owner can add the Box MCP to the config or use `/mcp`, while Claude Cowork users go to Settings → Connectors → Add → Box → sign in. Until then the owner pastes documents by hand, and once Box is connected the pulls become automatic.

Finally the owner selects the active modules, and Claude writes the config with `[DEFAULT]` markers on every remaining field.